**Does the pull request review cookbook for Claude Managed Agents use one big agent with every tool switched on?**

No. `CMA_review_pull_requests.ipynb` gives each step its own agent, and each of those agents gets only the built-in tools its step needs. Together they find, prove and fix the bugs in a pull request. Both versions of the code are mounted as session resources, and every session is capped with a budget. If you set one yourself, note that a Managed Agents budget's amount is in cents, so "500" means $5. The notebook belongs to the applied Claude Managed Agents cookbooks in the anthropics/claude-cookbooks repository.